# Worked example: which model a scheduled task uses in Claude Desktop on 3P

An organization runs Claude Desktop on third-party (3P) 20.12914.0 with this model list, where the first entry is the default model:

```json
{
  "inferenceModels": ["claude-sonnet-5", "claude-opus-5"]
}
```

Priya has two scheduled tasks in the Claude tab. Her summary task is saved with **Default model**, and her review task has Claude Opus 5 picked in the task.

**The provider reports that Claude Opus 5 is overloaded.** The review run continues on another model, as it would after a server error or a reply that the model doesn't exist or isn't allowed. Claude Desktop chooses up to two other Opus models and one Sonnet model, favoring entries marked `isFamilyDefault` and then the newest. This list has no other Opus model, so the candidate is Claude Sonnet 5, as long as its context window isn't smaller than the one the run uses. Priya's open Code session on Claude Opus 5 doesn't switch.

**The administrator removes `claude-opus-5`.** No Opus model of the same or a newer version remains, so the review task continues on the default model. Once `claude-opus-5` is listed again, the task returns to it.

**The administrator moves `claude-opus-5` to first place.** The summary task can use the new default from its next run, which can cost more. Because `alwaysStartWithDefaultModel` isn't `true`, this Claude tab task follows Priya's own model choice, and it would keep its model if the change left that choice alone. To hold the summary task on Claude Sonnet 5, Priya picks that model in the task.